A support-tools developer, Hanna, built a Zoom chat bot that assembles a long report whenever an event arrives. Her server finishes the entire report before it answers the incoming call, and those calls keep timing out.

The incoming calls are webhooks, requests sent to her server when an event happens. The Zoom plugin, a partner-built Claude plugin in Anthropic's knowledge-work-plugins repository, has a "Webhooks Time Out" entry in the deployment troubleshooting guide of its team-chat skill. Its advice for Zoom Team Chat integrations is one sentence: "Respond fast and move long-running work to async jobs."

An async job is work that runs separately, so the reply does not have to wait for it. For Hanna, that means changing the order of operations. Her webhook handler should send its response quickly, and the report should be built in an asynchronous job.